A tutoring company's Ruby grader has always capped Claude's reasoning with a fixed token allowance, sent as `budget_tokens`. After the team points it at Claude Opus 4.7, the Claude API rejects the requests with a 400.

The parameter no longer exists on that model. `budget_tokens` is removed on Fable / Mythos 5, 5.1 and 5.2, on Opus 4.7 and later, and on Sonnet 5 and later, and sending it to any of them returns a 400. On Opus 4.6 and Sonnet 4.6 it is deprecated.

The replacement is adaptive thinking, the mode requested without a token budget. It is what Fable / Mythos 5, 5.1 and 5.2, Opus 4.6 and later, and Sonnet 4.6 and later should use. In the Anthropic Ruby SDK, the team swaps the budget setting for this argument to `client.messages.create`:

```ruby
thinking: { type: "adaptive" }
```